**A memory file link that loops back on itself in Claude Code**

A memory file that is a link can end up leading to itself, in one step or by way of other links, and Claude Code doesn't load it. Two repairs work: replace the link with a regular file, or redirect it to a file that exists. Either one is followed by starting a new session. A loop like this is one example of what produces the `Instruction file not loaded` notice with the reason `where it leads couldn't be worked out`.